Who charges a company for Claude API calls made through its Google Cloud project? With Claude Models on Google Cloud (Anthropic managed), the work is split. Anthropic runs the API and measures what was used, but it never invoices the customer itself. It passes the metered amount to Google Cloud, which lists the charge on the Google Cloud bill through Google Cloud Marketplace. The reported quantity is expressed in one-cent ($0.01 USD) increments called Claude Consumption Units.